**Saying which rule and which workspace**

Disabling a workload identity federation rule for a workspace takes two identifiers: one for the rule and one for the workspace. Both travel as strings in the URL path. The rule's ID follows `/federation_rules/` and is named `federation_rule_id`, while the target workspace's ID follows `/workspaces/` and is named `workspace_id`. Together they fill in `/v1/organizations/federation_rules/{federation_rule_id}/workspaces/{workspace_id}`, the DELETE path of the Claude API's beta Remove Federation Rule Workspace endpoint.